A data scientist at an insurer reports that his Claude Desktop 3P requests still go to the company's default provider, although his research group was given a separate one. He is also in the regional group, whose only customization is one routing header.

The cause is how the Enterprise Admin Console combines permission policies, its per-group settings. A user with several policies gets the connection of the highest-ranked policy that sets **Inference provider** or another connection setting, and a request header counts as one. With the regional policy ranked first, he receives the organization-wide connection plus that header, and nothing from the research policy's connection or model settings.

To give him the research connection, the administrator opens **Organization settings > People > Permission policies** and drags the research policy above the regional one.